An advisor preparing for a client review can still get web results, provided they request a search or spell out specifically when and where to run one; a loose instruction like "use the web when it helps" falls short. Claude then keeps the search to exactly what was asked. The findings go in the chat by default, and in whatever place they end up, they carry a label saying they came from the web rather than a vetted provider. Anthropic's `pre-meeting` skill, in the Claude for Financial Advisors plugin, sets these terms.